**Smartling in the Claude plugin marketplace**

Smartling is a translation management platform that runs in the cloud. Its listing in the Claude plugin marketplace says that global brands use it to translate localized content and to manage that content at scale.

The plugin offered under the Smartling name is an MCP server, a component that makes a product's tools available inside an AI assistant. In this case the tools are Smartling's own translation and localization tools. With the server connected, a user can translate content and handle Smartling projects, jobs and quality issues directly from the assistant.

Instant translation is the first capability that the listing names. The server translates text through Smartling's MT API, and it applies three things that belong to the user: the glossary, the style guide and the preferred terminology.

The intended audience is people who already work in Smartling, namely localization managers, project managers and engineers. The listing describes them as wanting either fast answers or bulk actions without leaving their AI assistant. It gives four examples of such tasks: checking the status of a job, triaging quality issues, pulling a report and getting an instant translation.